Poisoned content in an AI agent's memory can remain active indefinitely unless something removes it. Time-to-live values and automatic expiry of unverified memory put a limit on that, and shorter retention for high-risk material such as external inputs or unverified tool outputs cuts exposure while leaving core operational data undisturbed. Anthropic's guide "Zero Trust for AI Agents" recommends these measures under the name context retention policies.